**Timeline: a night when an export is missing and the publish fails**

This sequence follows the rules of morning-plant-pulse, the skill in the Claude for Manufacturing plugin that prepares a site's Operations Command Center dashboard overnight. The skill calls a run safe to leave unattended when it asks nobody anything, is idempotent, and reports gaps instead of failing on them.

**Overnight.** One of last night's exports has not landed. The run proceeds without asking anyone, treating the missing export as a finding and not as an exception.

**Building the record.** The day record, one per production day under the key `<site>_<YYYY-MM-DD>`, follows `shared/contracts/pulse-day-record.md`. Because of the absent export it carries `data_complete: false`, names the gap, and holds null metrics. Zeros are never substituted.

**Publishing.** The publish fails, which the skill handles as a gap of the same kind. The page is saved as `pulse-output/operations-<site>-<day>.html`. Only if no file could be written would it go in the reply. The run closes with "The dashboard was not updated: [reason]."

**6am.** The supervisor has a page with the gap stated at the top. The skill's argument for finishing the run is that a silent run, stale data and a crash would all have looked identical at this hour: nothing to look at.

**Later that morning.** The late export arrives and someone runs the pulse again for the same production day. The re-run writes to the same key, overwriting any record for that day, and updates the same dashboard. No second record or page appears, so the meeting is not left disputing which of two reports is right.